Four departments at a bank are involved in launching an agent, and each assumes another is handling the tests. Lucia, the delivery lead, needs to settle who is responsible for what.

Anthropic's article "Don't let infrastructure slow down your agent build" (December 14, 2026) says it helps to agree on ownership and suggests a simple split:

- The team building the agent owns the evaluation harness, which runs and scores test cases, and the observability platform, which stores run transcripts.
- System owners own the MCP servers in front of their systems, through which the agent reaches them, and the capacity behind them.
- Security and data governance own access and retention.
- The business owns the test set and the expert time to review results.

Under this split, Lucia's question has a clear answer. The business supplies the test set and reviewers, while the agent's builders supply the harness that runs it.